# Glossary of settings that an older deployment meets on the way to 0.20.0

These entries define terms used when upgrading self-hosted Claude Managed Agents from 0.15.0 or earlier. Each entry states which starting releases it affects.

**`CHANGELOG.md` (0.13.0 archive).** A file to follow when your release is earlier than 0.13.0. It adds to the other changes. In the same way, the changes for 0.14.0 or earlier add to those for 0.15.0.

**`CMA_STORE__CREDENTIALS_ENCRYPTION_KEY`.** The database setting that holds the server's encryption key. When you come from 0.14.0 or earlier, the new server needs it to start.

**`cma-server reseal`.** The command to run after the upgrade if the old deployment had no encryption key. Stored credentials don't work until it has run.

**`earlierNames`.** A setting in the Kubernetes server values file that `helm upgrade` requires when you come from 0.15.0 or earlier. Use `true` for a server Deployment called `cma-onprem` and `false` for one called `cma-server`. It remains in the file for later upgrades. With `true`, commands take the earlier object names.

**`egress.mode`.** A Kubernetes setting that every sandbox values file needs when you come from 0.14.0 or earlier. The value `publicInternet`, together with `egress.clusterCIDRs` and `egress.cmaServer`, preserves the old default. The value `gateway` makes `helm upgrade` fail on releases after 0.15.0 unless the sandbox values file names your server's Services.

**Port 8400.** On Docker Compose after 0.14.0, it listens only on `127.0.0.1`. Remote clients need a TLS proxy on the Docker host.

**`sandbox.idleTimeout`.** A Kubernetes sandbox setting whose old default was `30m`. After 0.15.0, an idle sandbox and its processes end after about 5 minutes. Restore `30m` in every sandbox values file if agents leave processes running.